# Decision guide: Claude Code looks wrong or stops responding in the terminal

Match what you see to one of the cases below.

**Boxes, smears or wrong glyphs in an editor's terminal.** In the integrated terminal of VS Code, Cursor or Devin Desktop, suspect the terminal's GPU renderer. Running `/terminal-setup` inside Claude Code sets `terminal.integrated.gpuAcceleration` to `"off"`. You can also change that value by hand in the editor settings and reload the window.

**`>0q` at startup, or `>4m` after exit.** These short strings are leftover ends of two Claude Code control sequences, and they come from terminals built on a VTE library older than 0.53.

- On a Claude Code version earlier than v2.1.301, update. Version v2.1.301 and later omit both sequences when they identify such a terminal.
- On v2.1.301 or later with the text still showing, run `echo $VTE_VERSION` in the terminal's shell. For a VTE-based terminal, a number below `5300` confirms a library that predates 0.53, and the remedy is to update or replace the terminal so that it has VTE 0.53 or later.

**No response at all.** Start with Ctrl+C, which tries to cancel the operation in progress. If Claude Code stays frozen, you may have to close the terminal and restart. To continue the session afterward, run `claude --resume` from the directory where you were working.

**None of these fits.** `/doctor` inside Claude Code checks the installation, settings, extensions and context usage, and proposes fixes that it can apply once you confirm.